**What number should I watch when I try to cut my Claude API bill?**

*I've been sorting everything by price per million tokens. Is that the right metric?*

Use cost per completed task instead. Spend on the Claude API should be optimized in that unit, meaning what you pay to get one job finished, and the per-token rate is the wrong target. Token prices tell you nothing about how many turns a job takes or whether it succeeds. For that reason, every cost decision has to read cost and quality together. If a change lowers the token charges but leaves more tasks unfinished, it may have saved you nothing per task that actually got done.